**Q: A while back, Claude's Code Review re-reviewed my pull request and started with "LGTM" even though blocking issues from the first pass weren't resolved. I gather that was changed?**

Yes, that's correct. Claude Code 2.1.305 changed Code Review re-reviews so that they no longer open with LGTM while earlier blocking findings are still open.

The condition is specific. It concerns a re-review, meaning a later review of something Code Review has already looked at, and it applies while blocking findings from an earlier review remain open. In the situation you describe, with unresolved blocking issues from the first pass, a re-review under the 2.1.305 change doesn't begin with LGTM.